**Fallback when the per-session certificate file can't be built**

A Claude Code self-hosted runner normally merges the host's system CA bundle with your `GIT_SSL_CAINFO` certificates into a file for each session that uses Anthropic-managed git. If that step fails, git falls back to your file unmodified when checking Anthropic-managed git. To find the cause on v2.1.283 or later, search the runner's log for a `[runner:warn]` line with the text `did not build the certificate file`, then correct the problem it reports. Team and Enterprise plans have self-hosted environments in public beta.